The `ultracode` keyword in Claude Code asks Claude to write a dynamic workflow, a script orchestrating many subagents, and it can be dismissed in three ways. Wrapping the word in backticks as you type keeps that prompt a regular request:

```text
find every file that mentions `ultracode`
```

If the terminal has already highlighted the word, press Backspace right after it or press `Alt+W`; on macOS the key is `Option+W` with Option as Meta. Those two approaches cover one prompt. Turning off **Ultracode keyword trigger** in `/config` disables the keyword for every prompt.